An `approve()` helper in a subtitle-localization platform flips a studio to eligible as soon as it clears the company's screening, which Anthropic approved in writing. A reviewer notices that one studio cleared the screening but has never signed anything with the platform itself.

That helper tests only half of what Claude Platform requires. To mark a customer as eligible for Enterprise Frontier Safeguards (EFS) without Anthropic's eligibility list, both conditions must hold:

- The customer meets the platform's criteria that Anthropic approved in writing.
- The customer has a direct agreement with the platform.

For a marked customer, Anthropic accepts the platform's mark in place of its own verification. The helper should confirm the direct agreement as well as the screening result before it marks anyone on this basis. The studio with no direct agreement doesn't qualify for this route.